**Q: My team is about to start using Claude through Amazon Bedrock, and I'm the one who has to read up on it. I searched the Claude Help Center and figured the docs would be an article there. Where should I actually be looking?**

Go to the Claude in Amazon Bedrock user guide. That guide is the place to find documentation for Claude in Amazon Bedrock. The Claude Help Center does have an entry on this question in its Amazon Bedrock collection, dated March 16, 2026, but the entry doesn't hold the documentation itself. Its whole answer is a one-line pointer telling readers to visit the Claude in Amazon Bedrock user guide, so you can start your reading there.